**How to retrieve and read a project's collaborators with the Claude Compliance API**

These steps cover the "List project collaborators" operation in Anthropic's Claude Compliance API, from building the request to handling the response type.

1. **Choose the project.** The request path contains one placeholder, `{project_id}`, which stands for the project whose collaborators you want to see.

2. **Build the path.** Substitute the project's identifier into the template below. The method is GET.

   ```
   GET /v1/compliance/apps/projects/{project_id}/collaborators
   ```

3. **Expect more than individual people.** This endpoint returns a listing of the project's users, its groups, and its organization-wide grants, so code that assumes every collaborator is a single person leaves part of the listing unhandled.

4. **Plan for four variants.** The type `CollaboratorListResponse` describes what comes back, and it can be any one of four alternatives:
   - `User`
   - `Group`
   - `Organization`
   - `OrganizationRole`

5. **Keep the two organization variants apart.** `Organization` and `OrganizationRole` are distinct alternatives in the type, even though their names start with the same word. A handler with branches for only `User`, `Group` and `Organization` covers three of the four cases and misses `OrganizationRole`.

To review several projects, repeat the request with each project's identifier in place of `{project_id}`, because the path names a single project at a time.